**We'd like to save effort by having leadership, product and engineering all look at one shared dashboard. Does the metrics-review skill in Anthropic's product-management plugin back that approach?**

It does not. The skill lists "One dashboard for all audiences" among its dashboard anti-patterns, meaning the designs it advises against. Its reason is that executives, product managers (PMs) and engineers need different views, and it sums this up as "One size does not fit all." Under the skill's guidance, a team serving those three groups would give each one a view suited to it instead of pointing everyone at the same screen.